The funding-digest skill in the S&P Global plugin gives a default for the `role` parameter of `get_rounds_of_funding_from_identifiers`. For deal flow digests, which summarize recent funding rounds across watched sectors or companies, it says the right choice is almost always:

```
role="company_raising_funds"
```

The alternative value, `company_investing_in_round_of_funding`, is the investor role. The skill limits it to cases where the request is specifically to analyze an investor's portfolio activity.